**Q: I always figured the Claude Console and the Claude API used different default temperatures, Console at 0 and API at 1. Do I have that right?**

That was the case before February 24, 2025. On that date, Anthropic changed the default temperature for new prompts in the Console from 0 to 1, for consistency with the default temperature in the API.

The change applied only to new prompts, and existing saved prompts were left unchanged. A prompt saved earlier at the old default of 0 kept that value, while one created after the change started at 1. When comparing results from an older saved prompt with an API call, check the temperature stored on the prompt.